Before winter, a ski resort's developer has to upgrade the agent that edits lift-ticket prices in a desktop program. It calls Claude through Amazon Bedrock, and he wants to know every way Claude Haiku 5.5 can operate a screen there.

On Amazon Bedrock, computer use with Claude Haiku 5.5 has two accepted forms. One is the toolset, declared in `tools` as:

```json
{"type": "computer_toolset_20260801"}
```

The other is the `computer_20251124` tool, sent with the `computer-use-2025-11-24` beta header. That second option is stated for Amazon Bedrock specifically.

Whichever he picks, the Claude Haiku 4.5 setup has to go: a request to Claude Haiku 5.5 that declares `computer_20250124` returns a 400 error. Choosing the toolset also means dropping the `computer-use-2025-01-24` beta header.